deploy-check, one of the skills in the Rootly plugin for Claude, assesses a proposed deploy. It looks at the deploy's diff, its review and test evidence, its rollout safeguards, and Rootly incident context. From these it recommends GO, CAUTION, or NO-GO and gives its reasons. The skill is meant for use before deploying, for example ahead of shipping a branch or a PR (pull request).